**Briefing: the Manager 11 session at Code with Claude**

*The game.* Manager 11 is a football management game. Its origin goes back to Rye Smith's teenage years, when Smith first dreamed it up, and Smith kept returning to the idea for years afterward. The description of the Code with Claude session about the game credits Claude with ending that long wait, saying that Smith came back to it repeatedly "until Claude made it real."

*The founder.* Rye Smith is listed on the Code with Claude agenda under the company Spruik Co. Smith's name appears there on a Builder stage session titled "Same model, three different worlds: Japan, India, Australia," together with Jason Bigman of Anthropic, Sumeet Doshi of HaemoLink and Yuta Hayashi of Determinant, Inc.

*How the session is billed.* In the words of its description, the Manager 11 session is "the honest story of how one founder used AI to build a complex, living game from vision to shipped product." The founder in question is Smith.

*Announced topics.* The description names three areas of coverage:

1. The UI/UX decisions, meaning the choices about user interface and user experience.
2. The technical engine underneath the game.
3. What building with Claude actually feels like day to day.

*Attribution.* The statement that Claude made Manager 11 real and the characterization of the account as honest both come from the session's own description.